Work on glossary terms and their versions is covered by several tools in one Claude marketplace plugin. For new terms, the tool list shows `create_glossary_term` and `propose_create_glossary_term`. For versions, it shows `create_glossary_term_version`, `get_glossary_term_versions` and `compare_glossary_term_versions`. An AI agent reaches these five through the MCP server of DataHub, the plugin whose listing names them.